**Our wiki calls everything "the Anthropic Analytics API". Is that one thing?**

*I'm cleaning up the page, and a comment claims Console organizations can't use any of it.*

Split the entry in two, and remove the comment. The Usage and Cost Analytics API is reached through `client.beta.organization.analytics.usage` and `client.beta.organization.analytics.cost`, and it serves Console organizations and Claude Enterprise organizations alike. The Claude Enterprise Analytics API is a separate API for Claude Enterprise organizations, which call it with a scoped key that the primary owner creates in claude.ai. The confusion comes from the SDKs, where both APIs share the `client.beta.organization.analytics` accessor. Sharing that accessor doesn't make usage and cost analytics an Enterprise-only feature.